Turning Claude off is normally part of removing a Slack channel from Claude Tag with Anthropic's Terraform provider: you set `enabled = false` in the `settings` of `anthropic_beta_claude_tag_slack_channel` before destroying it. There is a case where `enabled` should be left exactly as it is, because the beta Claude Tag API (for Claude Enterprise organizations only) accepts the removal while Claude is still on. That case is a restricted compliance configuration.